"Can I just copy the whole token response into the container and let the agent renew its own login?" asks a developer whose legal-drafting agent runs in one sandbox per law firm, with each firm paying for its own Claude usage.

With Linked billing, part of Claude Platform OAuth (a Beta Service), the answer is no. Linking a customer returns an OAuth access token, which can bill only that customer and lasts at most 1 hour, plus a refresh token, which obtains new tokens, when the customer approved `offline_access`. The sandbox receives the access token alone. The refresh token never enters it. Your back end performs each refresh and delivers every new access token to the sandbox.

Before running an agent this way, read section 4.1(b) of Anthropic's Linked Billing Beta Terms, and take any questions about it to your Anthropic account team.